Every run of a Claude Managed Agents scheduled deployment (beta) becomes a session, and a session needs to know which agent runs and where. A developer who already calls `sessions.create` has no new format to learn for those two inputs, since deployment creation accepts them in identical shapes. They can't be omitted from the create request, where their names are `agent` and `environment_id`.